Listing, streaming, interrupting and archiving are the actions a developer can apply to the thread of an individual agent in a multiagent Claude Managed Agents session. A multiagent session is one whose agent hands work to other agents. Because each agent does its work in its own thread, an action such as an interrupt is aimed at a particular thread. The unit these actions operate on is the session thread.